**Q: I'm an admin setting up Claude Tag. I started filling in one of the preset connection forms, then realized I need a custom connection. Do I have to back out and begin again?**

No. Look in the preset connection form for a link labeled "Use a custom connector". It was added to the preset connection forms in Claude Tag admin settings with the Claude Code 2.1.267 release, dated September 9, 2026.

Its purpose was exactly your situation: an admin who has opened a preset form can switch to a custom connection without starting over. The link lives in the preset forms themselves, so stay in the form you already have open in Claude Tag admin settings and follow it from there.